Tomás maintains an app that already downloads call audio from Zoom Phone. His support team now wants the written text of each call too, and he is checking whether the permission he has covers it.

The text has a scope of its own. The granular OAuth scopes reference in the Zoom plugin for Claude, `granular-scopes.md`, lists the permission string for each Zoom endpoint. "Download a phone recording" uses `phone:read:call_recording`, but "Download a phone recording transcript" uses a separate scope, available unsuffixed, as `:admin` and as `:master`:

```
phone:read:recording_transcript
phone:read:recording_transcript:admin
phone:read:recording_transcript:master
```

To fetch both the audio and the transcript, Tomás keeps his `phone:read:call_recording` scope and adds one of the `phone:read:recording_transcript` forms alongside it.